**`/project:create_worktree` in Claude Code**

`/project:create_worktree` is a custom slash command that you define yourself by adding `create_worktree.md` to `.claude/commands`. The file holds a prompt asking Claude Code to create a Git worktree, a complete project copy in a separate directory, and it references `$ARGUMENTS` for the name.

```text
/project:create_worktree feature_a
/project:create_worktree develop
```

The first line creates a worktree named "feature_a", and the second creates one named "develop".